The account-creation step of a moving-company quote tool breaks when its developer adds the connector from the public listing. Real customers can reach the same broken step, and he needs it hidden until he ships a fix.

With sign-up from your connector (signing in with Claude is in beta), the entry point is a dialog box in Claude that offers **Continue with Claude**. After a failed test from the listing, he should ask Anthropic support to turn off that dialog box while he fixes the cause. Turning it off takes about 2 hours.

Repeating the test as a new user takes three resets:

1. Remove the connector from Claude.
2. Delete the test account in the quote tool.
3. Log out.